**Q: Need a checklist for fully retiring a plugin from Claude in Slack (Claude Tag).**

Bundles give Claude its tools in Slack, but they aren't the only place a plugin is attached. With the Claude Tag API (beta, Claude Enterprise organizations only):

1. Drop the plugin from any list your pipeline sends, so it isn't added back.
2. List your Bundles, read each one's plugins, and note which hold it.
3. Remove it from each of those Bundles.
4. If the API refuses to change a Bundle, remove the plugin there in claude.ai.
5. In claude.ai, remove it from attachments that step 2 can miss, including all of Slack, a Slack workspace, or a channel where an admin or member added it.

A session that's already running might still keep the plugin.